**Q: We've given each agent a cryptographically backed ID. For the Enterprise level, I believe the next step is issuing certificates. Correct?**

Correct. For agent identity verification, the Enterprise tier of Anthropic's guide "Zero Trust for AI Agents" calls for certificate-based authentication with full lifecycle management. In practice you issue an X.509 certificate to each agent and require certificate presentation for all service connections. You also implement certificate lifecycle management, including rotation and revocation. This strengthens the Foundation tier's unique cryptographic identifiers instead of replacing them, since each tier in the guide builds on the one before. Enterprise is the tier that the guide says most organizations with significant deployments should target; the Advanced tier above it moves to hardware-backed identity with attestation.